**Adding a workspace to a federation rule in the Claude API**

To attach a workspace to a workload identity federation rule in the Claude API, an Admin API key will not work, because the operation accepts only an OAuth access token with the `org:admin` scope. With that token, the caller sends a `POST` to the rule's `workspaces` path, filling in the rule's ID for `{federation_rule_id}`:

```http
POST /v1/organizations/federation_rules/{federation_rule_id}/workspaces
```

This operation is named Add Federation Rule Workspace.